**Reference: the files `modernize-review` touches**

In the code-modernization plugin for Claude Code, the `modernize-review` command collects a person's verdicts on business rules through a pop-up. In the paths below, `$system` is the name of the system under review.

**`analysis/$system/BUSINESS_RULES.md`** is read only. The command never edits it, and the answers are stored in the two files that follow.

**`analysis/$system/RULE_REVIEWS.json`** receives the answers by merging. The live progress pane's review deck, `/modernize-review-pane`, writes this same file. Its shape:

```json
{ "system": "<name>", "version": 1, "reviews": {
    "RULE-004": { "verdict": "confirmed", "at": "<ISO time>", "title": "<the rule's title>", "note": "<their words, optional>" } } }
```

The `reviews` object is keyed by rule id. In each entry, `at` is an ISO time, `title` is the rule's title and `note` is optional. The `verdict` takes one of three values: `confirmed` for the option Right, `wrong` for Wrong, or not wanted, and `discuss` for Not sure. An earlier entry is changed only when a new answer replaces it.

**`analysis/$system/RULE_REVIEWS.md`** is written from the JSON file. It holds a short paragraph, then a table with the columns `Rule | Verdict | When | Title | Note`, sorted by rule number.

**The report** is refreshed afterwards with:

```
python3 "${CLAUDE_PLUGIN_ROOT}/scripts/build_report.py" $system
```

This refresh is a convenience. If it fails, or `python3` is missing, the command says so in one line and carries on.